**Sending the AWS session token with Create Session**

Three AWS credential values appear in the Claude Platform on AWS example for the beta Create Session endpoint of Claude Managed Agents: `$AWS_ACCESS_KEY_ID`, `$AWS_SECRET_ACCESS_KEY` and `$AWS_SESSION_TOKEN`. The first two are joined by a colon in curl's `--user` option. The third is not part of `--user` and goes into a request header of its own, written `-H "x-amz-security-token: $AWS_SESSION_TOKEN"`. That header's name is `x-amz-security-token`.